Halfway through tidying an analysis script, a biology PhD student named Tomás decides he wants to continue with a different Claude model. His habit has been to quit Claude Code and relaunch it, which interrupts his work every time.

No relaunch is needed. The simplest way to change models in Claude Code is the `/model` command, entered directly inside the running session:

```
/model
```

Claude Code responds with an interactive menu of models. Tomás picks the one he wants, such as Sonnet 5.5 or Opus 5.5, and the change takes effect immediately. The command works the same whether his session runs in the terminal or in the "Code" tab of Claude Desktop. If he wants to confirm the result afterwards, running `/status` in Claude Code shows the model currently in use.